**My MCP tool hands back files as links. If Claude Code backgrounds the call, where do those links show up in the TypeScript Agent SDK?**

Look at `resource_links` on the `SDKTaskNotificationMessage` with `status: "completed"`. It lists the files that the tool returned by reference, each as an `SDKMcpResourceLink` entry with a `uri` and a `name`. The limits are 50 links and 64 KiB, identical to those on `tool_use_result.resourceLinks`.

```typescript
if (message.subtype === "task_notification" && message.status === "completed") {
  for (const link of message.resource_links ?? []) {
    console.log(link.name, link.uri);
  }
}
```

Claude Code drops the field entirely in two cases: the result had no links, or the task wasn't an MCP tool call. Agent SDK v0.3.257 or later is required.